**Why command-line settings reach Chat, Cowork and Code**

An administrator who adds proxy values or a `requiredMaximumVersion` to Claude Code's managed settings for Claude for Government affects more than terminal sessions of the early-access command-line tool. Chat, Cowork, and Code in the desktop app on the same device are also run by a Claude Code that reads those administrator-deployed settings. The app in question is Claude Desktop, which has its own Claude Code for all three.